**Lab exercise: wait for a dream, branch on the outcome, attach the store**

*Setup.* You need research preview access to dreams in Claude Managed Agents, the Python SDK, and a `dream` returned by `client.beta.dreams.create`. A dream asynchronously turns a memory store and past sessions into a new, cleaned-up store.

*Step 1: wait.* Expect minutes to a few hours, depending on the number of input transcripts.

```python
while dream.status in ("pending", "running"):
    time.sleep(10)
    dream = client.beta.dreams.retrieve(dream.id)
```

*Step 2: interpret the exit.* Leaving the loop does not prove success. With `completed`, `outputs` references the new, fully populated store. With `failed` the run hit an error, and with `canceled` it was stopped. In both of those cases the output store stays as it was, holding partial contents you may inspect or remove through the Memory Stores API.

*Step 3: review.* Open the output in the Claude Console or read it with the Memory Stores API; it is a normal memory store in your workspace. Rejecting it means deleting or archiving it, and your inputs are intact because a dream never modifies or deletes them.

*Step 4: adopt.*

```python
if dream.status == "completed":
    output_store_id = next(
        output.memory_store_id for output in dream.outputs if output.type == "memory_store"
    )
    session = client.beta.sessions.create(
        agent=agent_id,
        environment_id=environment_id,
        resources=[{"type": "memory_store", "memory_store_id": output_store_id}],
    )
```

This session uses the output in place of the input store. Attaching the two side by side is also allowed.